If you manage a Claude Console organization and want to see where the money goes, project tags aren't the tool for you. Those beta labels on claude.ai projects are intended for Claude Enterprise organizations. The Console route divides cost by workspace, and the API that provides this breakdown is the Usage and Cost Analytics API.